**Q: I asked Claude Code for a settings page and got only the bare layout. Technically it's what I asked for, but I wanted the whole thing. How do I get the fuller version?**

Add `be ambitious` and list what the fuller version includes. In Claude Code, Claude tends to read a request conservatively and build the smallest thing that satisfies it, since it can't see how much you were hoping for. When you want edge cases handled and the natural follow-on work included, say so:

```text
build the settings page from the mockup. be ambitious: empty and error states, the save flow wired up, keyboard navigation, not just the layout
```

The phrase helps because it tells Claude about scope, which only you know. It isn't an instruction about how hard to think; the effort level is the main control for that.